Flagging an offer generally while blocking it in one state takes two rules with a shared trigger and opposite scopes. The Claude Cookbook content moderation notebook shows this with a made-up policy sentence: sign-up bonuses above $1000 are flagged for review, but blocked outright in New Jersey. The output had a `block` rule limited to `state eq "NJ"` and a `flag` rule covering `not state eq "NJ"`, each with the `when` condition `signup_bonus_over_1000 eq true`. The notebook's `compile_single_rule` function produced both.